**What fires, and what stops, a timed listener in the email-agent demo**

When a cron expression comes due in the email-agent demo of anthropics/claude-agent-sdk-demos (Claude Agent SDK, TypeScript), a `node-cron` job passes the current time and the expression to the listeners manager:

```typescript
await manager.checkEvent("scheduled_time", {
  timestamp: new Date(),
  cron: schedule.cron
});
```

No job is created for a listener ID that is not found, or for a listener whose `config.event` is anything other than `"scheduled_time"`. Halting one job takes `stopJob(listenerId)`, while halting every job takes `stopAll()`. The class responsible is `CronScheduler`, defined in `ccsdk/cron-scheduler.ts`.